**Block the request and Allow the request for uploaded files**

**Block the request** refuses a file, and **Allow the request** lets it proceed, when the AI security server for Claude Enterprise Inference hooks is unreachable or verdicts time out. File checks are in beta, and two exceptions apply. Some failures can cause a file to be refused under either setting, even when file checks are off. And if Anthropic can't read whether the organization may use Inference hooks, a file goes ahead unchecked under **Block the request**, with the organization's size limit not applied.